If Anthropic is still reviewing a Cyber Verification Program application or enrollment for a Claude API user profile, or has approved something that does not yet apply to the profile, and nothing is `active`, the profile reads `pending`. If Anthropic declined or took back an earlier approval, the profile is not in the program, nothing more is awaited, and it reads `rejected`. Both values appear in `programs.cyber.status`, which is served when no user-profiles beta header is sent and is fully reported only when the profile is retrieved.